`client.Beta.Organization.ServiceAccounts.Workspaces.Add` puts a service account into a workspace. This beta method of the Anthropic Go SDK sends POST /v1/organizations/service_accounts/{service_account_id}/workspaces and returns `*anthropic.BetaServiceAccountWorkspaceMember` with an `error`. Its arguments are a context, the service account ID as a string, and params of type `anthropic.BetaOrganizationServiceAccountWorkspaceAddParams`. The positional string names the service account, not the workspace.

```go
client.Beta.Organization.ServiceAccounts.Workspaces.Add(ctx context.Context, serviceAccountID string, params anthropic.BetaOrganizationServiceAccountWorkspaceAddParams) (*anthropic.BetaServiceAccountWorkspaceMember, error)
```